**Your own tooling** is an option in the **Create in AWS** step of the Claude Console's **Connect storage** dialog, for building Enterprise Frontier Safeguards (beta) customer-owned storage on Amazon S3 resource by resource. You build from the CloudFormation template: select **CloudFormation** to download it, then select **Your own tooling** and note the external ID and the role ARNs. Copy every setting, because **Test setup**, the dialog's check, compares parts of your setup against the template. Replace its `${…}` placeholders with your values, and use `aws` for the partition.